**Q: So I've read two descriptions of wiring an MCP server to Claude, one per request and one on an "agent." Which is right?**

Both are, for different products. With the Messages API, the beta MCP connector is configured on each request: list the remote Model Context Protocol (MCP) server in `mcp_servers` and add a matching `mcp_toolset` entry to `tools`.

```json
{
  "mcp_servers": [
    {
      "type": "url",
      "url": "https://mcp.example.com/sse",
      "name": "example-mcp",
      "authorization_token": "YOUR_TOKEN"
    }
  ],
  "tools": [
    { "type": "mcp_toolset", "mcp_server_name": "example-mcp" }
  ]
}
```

Such requests also need a beta header, for example `mcp-client-2026-11-21`. In Claude Managed Agents, also beta, the MCP servers are declared on the agent, and each session supplies credentials by referencing a vault. Microsoft Foundry lists only the Messages API approach.